After a test run of the firm's new meeting-briefing agent, an analyst is looking for the slide deck for a client meeting and wants to know where it landed and which part of the system created it.

The Meeting Prep Agent managed-agent template in Anthropic's anthropics/financial-services repository gives file creation to one tier, `pack-writer`, which it labels the Write-holder. This tier has the `Read`, `Write` and `Edit` tools and no connectors. Its output is a PowerPoint file at this path:

```
./out/briefing-<client>.pptx
```

The analyst should look in `./out/` for the file named after the client. `pack-writer` never opens client-provided content directly. Client documents and inbound emails are treated as untrusted, and in the three-tier split only `news-reader` touches them, so the tier able to write files is kept away from that material.